`session.budget_reached` is a Claude Managed Agents webhook event (beta) that fires when a session reaches its budget and pauses. It fires at most once for each budget value you set. Changing the budget arms the event again, so a session whose budget was changed can send another `session.budget_reached` when it reaches the new value.